**If I push a bad update, does my plugin vanish from Anthropic's directory?**

No. The listing continues to serve the last published version until a newer one is published. That stays true when the new version doesn't pass the checks, and when it's held for a reviewer, meaning an Anthropic reviewer has to read and clear it before it can go live.

One failure has a longer effect. When the security scan fails a new version, the versions after it also wait until an Anthropic reviewer clears the plugin. Pushing a clean commit won't go live by itself in that case, and the last published version remains listed in the meantime.